`content()` on `event.asAgentMessage()` gives the blocks that make up an agent message from a Claude Managed Agents session (beta). The Java reconnect loop iterates over them and prints the text of each block that has a text value. This happens only for events that pass the duplicate check and for which `isAgentMessage()` is true.

```java
Optional<Map<String, JsonValue>> obj = event._json().orElseThrow().asObject();
if (!seenEventIds.add(obj.orElseThrow().get("id").asStringOrThrow())) continue;
if (event.isAgentMessage()) {
    event.asAgentMessage().content().forEach(block -> block.text().ifPresent(textBlock -> System.out.print(textBlock.text())));
}
```

`seenEventIds` is the set of event ids already encountered.